A developer on a fitness-coaching app has a token tied to her team's workspace and hopes to use it to tidy up only that workspace's keyless CI access. She asks a colleague whether there is a narrower credential for the job.

The Workload Identity Federation (WIF) endpoints of the Claude Admin API, which manage service accounts, federation issuers and federation rules, have one requirement for every request: an OAuth bearer token that carries the `org:admin` scope. Anthropic grants that scope only to users and service accounts that hold the admin role, so a developer without the role cannot obtain such a token.

The scope is also wider than she expects. It gives access to the whole organization, and the WIF endpoints ignore any workspace binding. A token used here is therefore never confined to her team's workspace, even when it is bound to one.